The marketing-claims-review skill, part of the product-legal plugin in Anthropic's claude-for-legal GitHub repository, sorts marketing claims into five categories: vague or subjective, specific factual, comparative, implied and absolute. It describes these as structural patterns a reviewer should be able to recognize. Placing a phrase in a category does not settle whether it is actionable. The skill says that question depends on the currently operative rule in the applicable jurisdiction, the specific substantiation available and the audience, and that this must be researched before concluding.